# A conversation on day one of a Claude API project

**Ines (new to the team):** The meeting-notes feature has to feel quick. Should I write the shortest prompt I can right away?

**Tomas (tech lead):** Not yet. Start by engineering a prompt that works well with no restrictions on model or prompt. Speed work comes afterward. If you optimize too early, you may never find out what top performance looks like for this task.

**Ines:** What exactly will we be optimizing later?

**Tomas:** Latency, meaning how long the model takes to process your prompt and generate an output. Model size plays a part, and so does prompt complexity. The underlying infrastructure does too, both what supports the model and what supports the point where the interaction happens.

**Ines:** Which of those can we act on?

**Tomas:** There are three main moves for Claude. We can choose a faster model that fits the job, we can trim tokens from the prompt and the output, and we can stream the response.

**Ines:** Why does trimming help?

**Tomas:** Each token is something the model has to process or generate. Reduce the count on either side and the response comes faster. The goal is to do that while performance stays high.

**Ines:** So I delete everything that isn't an instruction.

**Tomas:** Delete what is redundant or unnecessary. Keep what makes your intent clear. Claude doesn't know that our notes go to sales managers unless the prompt says so, and with vague instructions it might not make the inference you wanted. Aim for clear and concise together.

**Ines:** How will I know where to stop?

**Tomas:** Probably by trying versions. The balance among clarity, output quality and token count can take some experimenting.